**Q: How does a data-explorer playground color the SQL in its live preview?**

The data-explorer template of the Playground plugin for Claude Code, used for single-file HTML query builders and similar tools, renders syntax-highlighted output with `<span>` tags that carry color classes by token type. Its example function is:

```javascript
function renderPreview() {
  const el = document.getElementById('preview');
  // Color-code by token type
  el.innerHTML = sql
    .replace(/\b(SELECT|FROM|WHERE|JOIN|ON|GROUP BY|ORDER BY|LIMIT)\b/g, '<span class="kw">$1</span>')
    .replace(/\b(users|orders|products)\b/g, '<span class="tbl">$1</span>')
    .replace(/'[^']*'/g, '<span class="str">$&</span>');
}
```

`renderPreview()` finds the `preview` element and sets its `innerHTML` to the result of three chained regex `.replace()` calls. SQL keywords are wrapped in class `kw`, table names (here `users`, `orders` and `products`) in class `tbl`, and quoted strings in class `str`.